Per-message effort is the feature that sets a new effort level in the middle of a conversation, using an `output_config` attached to an individual message, while the prompt cache stays intact. Support among these models differs slightly:

- Claude Fable 5.1 and Claude Opus 5.5 support it.
- Claude Sonnet 5.6, Claude Haiku 5.5 and Claude Opus 5 support it on supported platforms.

Two models add a restriction. With `thinking: {"type": "disabled"}` in the request, Claude Haiku 5.5 and Claude Opus 5 return a 400 error when the level is changed this way.